Finishing a job is not the same as finishing it cleanly, as Cognition found on one database migration: a prior Opus model technically completed the work yet left a series of subtle bugs behind. A different approach showed up on a migration that earlier models had stumbled over. The model declared up front its invariants, the conditions it committed to preserving, and then carried out the work against them. That model was Claude Fable 5.